**Q:** I've just finished populating the P&L tab. What does Anthropic's modeling skill have Claude review on that sheet?

**A:** For the Income Statement, the 3-statement-model skill in the anthropics/financial-services repository lists six quality checks to run after the template is populated. Revenue for historical periods should match source data, and all expense line items should sum to reported totals. The subtotals Gross Profit, EBIT, EBT and Net Income should calculate correctly. The tax calculation logic should be appropriate and handle losses correctly. Forecast drivers should reference the assumptions tab, with no hardcoded values. Period-over-period changes should be directionally reasonable.